An insurer may not want its chatbot guessing about next year's products or agreeing to terms it has no authority to accept. Limits like these might already be written down in the company's support policies or brand guardrails. When building a support agent on the Claude API, a developer turns the important ones into direct instructions about how Claude should treat the customer and adds them to the prompt. These instructions are the prompt's dos and don'ts, which Anthropic's Acme Insurance example keeps in a Python constant called `ADDITIONAL_GUARDRAILS`.